**Getting an Electron app into a Zoom meeting**

Before a desktop Electron app joins or starts a Zoom meeting and binds its controllers, two things happen in the flow that the partner-built Zoom plugin for Claude describes as typical. Signing is done on the backend, which produces a short-lived JSON Web Token (JWT) for the Meeting SDK. The Electron app then initializes the SDK and authenticates. This order of backend signing, SDK initialization and authentication, then joining or starting with controllers bound, begins the plugin's Electron Meeting Embed use case.